The lesson-navigator component is part of AI School by MakeBox, a learning plugin in the Claude marketplace. It finds, opens and works through the school's lessons. Completion of a lesson is recorded after the learner confirms. The plugin's listing says to use lesson-navigator when the learner asks for a lesson, for the next step, for an exercise or to mark a lesson done.